**Plugin marketplace (Claude Code)**

A plugin marketplace in Claude Code is a directory or repository that contains a `.claude-plugin/marketplace.json` file. That file works as a catalog: it names each plugin on offer and records where Claude Code should fetch it. The owner publishes the marketplace by pushing the directory to a git host. From then on, anyone who has access to it can register the marketplace in Claude Code with a single command and install the plugins that it lists.